**The refresh-token grant behind `claude auth login`**

The refresh-token grant created by `claude auth login` lets the Claude Code CLI renew its short-lived claude.ai access token automatically. The grant itself is capped at 30 days, counted from the initial login. On a long-lived CI host, such as one that tests a self-hosted environment (public beta on Team and Enterprise plans), re-run `claude auth login` interactively on that host before the login's earliest end date.